**How individual tools interact with prompt caching on the Claude API**

Prompt caching on the Claude API stores a prefix of the request so that later requests can read it without reprocessing it. The prefix has a fixed order: `tools`, then `system`, then `messages`. A change at one level invalidates that level and every level after it. Tools differ in how they touch this hierarchy, and four cases show the range.

Web search and web fetch are server tools, and their presence matters to the cache. Switching web search on or off from one request to the next invalidates the system cache and the messages cache. Web fetch has the identical effect: a request that adds it or drops it loses the cached system and messages content. An application that wants steady cache hits over a long conversation therefore keeps both tools in the same state on every turn.

Code execution is also a server tool, but its main caching property is one of separation. The state of its container is independent of the prompt cache. The container and the cached prompt prefix are two different things, and a developer reasons about them separately.

Tool search is the case built for change. A tool marked with `defer_loading` stays out of the system-prompt prefix. Once the model finds it through tool search, its definition arrives in the conversation history as a `tool_reference` block, and the prefix cache is preserved. This gives an application a way to bring in tools on demand while continuing to hit the same cached prefix.